# The canva-creator Worked Example: An Overview

Anthropic's small-business plugin, published in the GitHub repository anthropics/knowledge-work-plugins, gives Claude 44 skills for finance, sales, marketing, operations and hiring. One of them, canva-creator, comes with a worked example titled "Retail Boutique Brief → Campaign". It follows a sample business, the women's clothing boutique Bloom & Thread in Charleston SC, as a content brief becomes a scheduled social campaign.

## Assumed subscriptions

The example is written for a business on Canva Teams, without Enterprise, and on HubSpot Marketing Hub Professional. Canva is where the designs are made, and HubSpot is where the posts are scheduled.

## The input

The work starts from a brief that another skill, content-strategy, produced and the owner approved. The summary reads:

```
Push hard: Linen summer dresses (top seller, trending +22% MoM)
Hold steady: Accessories
Seasonal opportunity: Back-to-school transition (Aug 15 pivot)
Offer: Buy 2 dresses, get 1 accessory free (runs June 1–July 31)
Channels: Instagram feed, Instagram story, Facebook feed
Cadence: 3× per week, Mon/Wed/Fri, 10 AM ET
Voice: Warm, conversational, light humor. No corporate copy.
```

Its seven lines say what to push hard, what to hold steady, which seasonal opportunity is coming, what the offer is, which channels to use, how often to post and how the brand sounds.

## The four stages

From that brief the example moves through four stages in order:

1. **Posting calendar:** a dated plan of posts, presented for approval.
2. **Canva asset generation:** the designs for those posts.
3. **Caption drafts:** the text that accompanies each post.
4. **HubSpot staging:** creating the campaign and queuing the posts.